A transcript from an agent session in Claude Managed Agents (beta) persists until you delete it yourself, since sessions are stateful resources. In terms of data retention status, Managed Agents is marked as not eligible for ZDR, which stands for zero data retention. The only case left out of that rule is Managed Agents that is self-hosted and falls under Legacy ZDR.